**My model of our Claude agent says prompt caching will cut costs far more than several-fold. Too good to be true?**

Treat it as a sign to recheck the estimate. Anthropic's published results for agent loops, where each turn resends the growing conversation, show a several-fold cost reduction from prompt caching at high cache hit rates. The current figures are on the Cost Optimization page, and that range serves as a sanity bound for a caching estimate on a specific workload. If yours lands well beyond it, verify that you counted only input that is shared and byte-stable across requests, and that you used the cache-read rate for your model, which differs between models. The published range is directional and guarantees nothing for your project.